**Claude's workflow suggestion looks lovely, but we're a tiny nonprofit with no budget, no IT person, and staff who've barely used AI. Do we have to start over?**

No. Continue the same conversation in Claude.ai, state your real constraints, and ask Claude to simplify the proposed solution. For example:

```
The solution you suggested sounds great, but I need to adjust for our reality. We can only use free tools, we don't have technical expertise on staff, and I need this to work for someone with limited AI experience. Can you simplify this and make it more accessible?
```

Free tools only, limited technical expertise, and team members who are new to AI are all constraints that Claude can adjust the workflow plan around.